**Code review question. A pull request touches one line, the Claude model ID. Our requests have no `effort` parameter. Anything cost-related I should raise before approving?**

Yes: ask which effort level the requests will run at afterward. When a Claude API request leaves `effort` unset, the model's own default applies, and default effort differs from one model to another. The one-line change can therefore move every request a level higher or a level lower, although nothing in the diff mentions `effort`. Have the author look up the default for both the old model and the new one in current documentation. Per-model defaults change across releases, so a value someone remembers isn't reliable.